**Telling a busy fallback model from other causes**

A developer using the Claude API's beta server-side fallback may get the previous model's refusal and want to know whether the fallback model was simply too busy. When overload or rate limiting kept it from running, the refusal carries that model's name. The same spot holds `null` when a compaction summary was declined, a streamed tool-use block was still open, default routing had no model for the category, the category was excluded, or a workspace rate limit of 0 blocked the model. The field to read is `recommended_model` inside `stop_details`.